Three practical problems face a researcher who brings AI into their work: how to get analytical help while keeping sensitive data unshared, how to obtain verifiable answers that expose their code, assumptions and sources, and how to delegate an entire workflow and then test the output for trustworthiness. These are the stated learning outcomes of AI Fluency for Scientists, a beta course on Claude Academy.